For a base URL that uses a non-default port, Claude Code 2.1.285 changed how requests to Claude Platform on AWS, Mantle and Bedrock are formed. The port number became part of the header that is covered by the signature, specifically the SigV4-signed Host header.